**Memory and just-in-time context on the Claude API**

An agent that works for a long time piles up more information than it can usefully hold in its context window. Just-in-time context retrieval answers this by leaving information out of the window until it is needed. The agent writes down what it learns and fetches it again on demand, so that it does not have to load everything relevant at the start. On the Claude API the key primitive for this pattern is the memory tool. The active context stays focused on the step at hand, which is critical in long-running workflows where loading everything at once would overwhelm the window.

Two other context engineering features look similar but have a different reach. Tool-result clearing replaces old tool outputs with placeholders, and compaction distills the conversation into a summary. Both act on the context as it currently stands. A new session begins with an empty window, leaving nothing to clear or summarize, so neither feature carries knowledge forward. Persistence from one session to the next is the problem that memory solves.

The Claude API offers the feature natively as the `memory_20250818` tool. Its interface is a set of full file operations on a memory directory, not a key-value lookup: Claude can create, read, update and delete files that outlast the conversation.

Those operations run client-side. Claude issues a tool call describing the memory operation that it wants, and the developer's application performs that operation locally. Because the application does the actual reading and writing, the developer has complete control over where the data is kept and how it is stored.